Two years of habit at an accounting software vendor say that every certificate lists its hostnames one by one. A developer there is about to let Claude reach a new invoice-search server and wonders whether the certificate already in place will still be enough.

The first check when adding a route to an MCP (Model Context Protocol) tunnel in Claude Enterprise is the proxy's server certificate, because a route, which maps a name to an internal server, brings a new hostname. The outcome depends on the certificate's kind. A wildcard certificate, such as the one from the tunnel's setup component, already covers the new hostname, and nothing has to change. Any other kind has to be renewed with a certificate that also covers it.

The vendor's certificate names individual hosts, so the developer renews it to include the new hostname. This check applies on each cluster or host that runs the tunnel stack.